The Subframe plugin, a UI design tool in the Claude marketplace, provides deletion tools for its design objects. Eight of them are named for the object they remove: `delete_canvas`, `delete_component`, `delete_design_document`, `delete_folder`, `delete_page`, `delete_project`, `delete_snippet` and `delete_theme`. Each name follows the same pattern, with `delete_` placed before the kind of object.